**Q: In my terminal assistant I print stream events, then prompt with `input()` at the bottom of the same loop, and I queue anything typed until the tools finish. Does that design suit a Claude Managed Agents session with async tools?**

Two parts should change. First, move the prompt out of the loop that reads the event stream, onto a separate thread for instance, so that waiting for the keyboard never stops you from reading events. Second, drop the queue. Async tools let the agent keep working and reply to messages while calls run, so pass each message along the moment it's typed with `events.send` (`client.beta.sessions.events.send` in the Python SDK), open tool calls or not. The session must have been created with `async_tools={"type": "enabled"}` for this to apply.